Which calls should raise a pop-up? A film festival's scheduling app answers that by reading its own config file: tools set to always need sign-off get a dialog, and the rest get none. One afternoon a call to an unlisted tool waits for a decision that nobody is shown.

With Claude Managed Agents, two permission policies can end in a question for the client. `permission_policy: { type: 'always_ask' }` is the obvious one. `{ type: 'auto' }` also produces a question when the server reaches no determination. In both cases the tool-use event (`agent.tool_use`, `agent.mcp_tool_use` or `agent.custom_tool_use`) carries `evaluated_permission === 'ask'`.

The app should therefore gate its dialog on that field and ignore the configured policy. In TypeScript the test is `event.evaluated_permission === 'ask'`, and the reply is a `user.tool_confirmation`. Calls that the server denies under `auto` show `'deny'` and must not be confirmed, since doing so returns a 400.